An unflagged session in self-hosted Claude Managed Agents hasn't necessarily been reviewed. It may belong to an agent that no administrator selected, it may be older than 28 days, or it may be so large that checks passed over it. The age and size rules are two of the three limits of risk detection, the feature that reviews agent sessions for risky acts. The third limit concerns cost: daily spend is limited to $2,000 USD, counted at list prices.